**Adopting an MCP authorization extension leaves the core protocol unchanged**

An MCP implementation is free to skip the additional authorization mechanisms that extensions to the Model Context Protocol define. If it does take one on, it gains new capabilities, and core functionality is neither altered nor broken by the extension. The authorization specification (version 2026-07-28) has a word for each of these qualities. The freedom to decline makes MCP authorization extensions optional, and the preservation of core behavior makes them additive.